**My forecast multiplies last month's Claude Opus 4.6 token counts by the Claude Opus 5.6 rates. Anything wrong with that method?**

The token counts are the weak spot. Claude Opus 5.6 does cost less per token than Claude Opus 4.6, but the same text can take more tokens on Claude Opus 5.6. Your formula assumes identical counts on the two models, so it can overstate the savings. Base the forecast on how many tokens your text takes on Claude Opus 5.6, then apply the new rates.

Forecasts that start from Claude Opus 4.5 or Claude Opus 4.1 usage have the same problem: each token is cheaper on Claude Opus 5.6, while a given text can need more of them.